**What does the Claude Academy enrollments response look like?**

*I'm designing a database table and want the fields. Also, what does an empty result mean?*

The Admin API's list response for a Claude Enterprise organization has a `data` array and a `next_page` field. Each item in `data` is an enrollment, one member's record in one course:

```json
{
  "type": "academy_enrollment",
  "id": "acen_01HXYZABCDEFGH",
  "actor": {
    "type": "user_actor",
    "user_id": "user_01J3K4L5M6N7P8",
    "email_address": "sam@example.com"
  },
  "course_id": "acco_tk9do23ky8ac",
  "course_title": "Claude Code 101",
  "status": {
    "type": "completed",
    "completed_at": "2026-10-08T18:04:00Z"
  },
  "created_at": "2026-10-03T16:20:00Z",
  "updated_at": "2026-10-08T18:04:10.250000Z",
  "badge_issued_at": "2026-10-08T18:04:10Z"
}
```

The top-level fields are `type`, `id`, `actor`, `course_id`, `course_title`, `status`, `created_at`, `updated_at` and `badge_issued_at`. An empty `data` array means that no Claude Academy enrollments count toward your organization.